# Data retention in the Message Batches API

The Message Batches API keeps data for 29 days, because processing Claude Messages requests asynchronously requires storing them. For that reason the feature is not eligible for zero data retention (ZDR). The number 29 also governs downloads: a batch's results are available for 29 days, counted from the creation of the batch. Once that period is over, the batch itself can still be viewed, while its results can no longer be downloaded.